**Okay, my PAR call for Sign in with Claude worked and I have a `request_uri`. Do I now add scope, state and the rest to the authorize URL like before?**

You don't need them there; the pushed authorization request (PAR) already delivered those values to `auth.claude.com`. Answer the user's sign-in click with a 302 redirect to `https://auth.claude.com/oauth/authorize`, carrying only `client_id` and `request_uri`. In Python:

```python
from urllib.parse import urlencode

AUTH = "https://auth.claude.com"

def authorize_url(par: dict) -> str:
    query = urlencode({"client_id": CLIENT_ID, "request_uri": par["request_uri"]})
    return f"{AUTH}/oauth/authorize?{query}"
```

`CLIENT_ID` is your app's client ID, and `par` is the dictionary where you kept the `request_uri` from the PAR response. The returned string is the redirect target. Sign in with Claude is in beta, so these details can change.